How many billing records does a hotel-review analytics service need when one client chain has three regional offices? The developer assumed one per office, then learned that two offices share a Claude organization and the third has its own.

With Linked billing, a beta feature of Claude Platform OAuth, the count follows Claude organizations. Create one user profile, the record in your own organization that represents a customer, for each Claude organization that will link. This chain needs two: within one app, an organization can link to only one profile, and a profile to only one organization.

Each create request sends a name and `reference_id`, which is your own ID for the customer. If the service already has a profile for one of those organizations, skip creation and link that profile, unless it's archived. Linking leaves its ID and usage history unchanged.